A tool name made of `action__` followed by an uppercase action, such as `action__ADD_VENDORS` or `action__ADD_POLICY`, fits the convention used across every tool shown on one Claude marketplace listing. The uppercase part opens with a word like ADD, APPROVE, ARCHIVE, ASSIGN or ACCESS, for example `action__APPROVE_RISK_V2`. That listing belongs to Sprinto, the plugin that helps authorized organization users with compliance status, audits, policies and evidence.